Fifteen minutes is how long the pairing code lasts that links a Slack workspace to a Claude organization in Claude Tag, so it should be passed promptly to whoever is setting up Claude Tag. Once the Claude app is installed, there are two ways to get the code. In a direct message with Claude, send this word alone:

```
connect
```

In a channel, avoid guest and shared channels, where Claude can decline to reply, and use one belonging solely to the workspace. The message to post there, with nothing else in it, is `@Claude connect`.